**None** is one of the values for **Which sites to allow** on individual Claude plans and for **Domain allowlist** on Team and Enterprise plans. Despite its name, it doesn't block every host for shell commands in a Cowork task. Those commands can reach `anthropic.com` and `claude.com` hosts, along with whatever domains are entered under **Add a website** (individual plans) or **Additional allowed domains** (Team and Enterprise).